**Our team does its email testing in Mailtrap's sandbox, and I'd love to have an assistant set up and tidy the projects and inboxes. Does the Mailtrap plugin cover that?**

It has tools for both. The Mailtrap plugin in the Claude marketplace is an MCP (Model Context Protocol) server, and for projects in the sandbox, Mailtrap's email testing environment, it offers `list-sandbox-projects`, `create-sandbox-project` and `delete-sandbox-project`. Sandbox inboxes get five tools: `create-sandbox-inbox`, `get-sandbox-inbox`, `update-sandbox-inbox`, `delete-sandbox-inbox` and `clean-sandbox-inbox`. The two sets are not symmetrical. Projects have list, create and delete tools, while inboxes have create, get, update, delete and clean tools, with cleaning and deleting listed as separate tools.